A terminal is enough to pull the inclusion proof for one event in the beta Access Transparency log. The Compliance API expects the event's log position as the query parameter `leaf_index` on a GET request, with your key read here from `ANTHROPIC_COMPLIANCE_ACCESS_KEY`.

```bash
curl --fail-with-body -sS -G "https://api.anthropic.com/v1/compliance/transparency_log/inclusion" --data-urlencode "leaf_index=41" -H "x-api-key: $ANTHROPIC_COMPLIANCE_ACCESS_KEY" -H "anthropic-version: 2026-10-21"
```

Replace 41 with the `transparency_log_leaf_index` from your Activity Feed event. The options that pass it as a query parameter are `--data-urlencode` and `-G`.